A property-management software firm has linked its Google Cloud projects in Anthropic's Verification Portal. It wants retained Claude data for landlord customers stored in its own bucket, but it has no files for building that storage and isn't sure what comes next.

The next step for Enterprise Frontier Safeguards (EFS) on Claude models on Google Cloud (Google managed), in beta (Preview), is approval. The firm asks its Anthropic account team to approve the organization as an EFS platform. The request gives the organization's name, says whether the firm will use its own encryption key, and lists the number of each project that will call Claude with EFS. This command turns a project ID into its number:

```bash
gcloud projects describe PROJECT_ID --format='value(projectNumber)'
```

When the account team asks, the firm accepts the EFS terms for customer use.